An error shown for an Anthropic telemetry destination may be an old one, since successful deliveries after a failure leave the error fields in place. Comparing two timestamps settles it: a `last_success_at` later than `last_error_at` means a delivery has gone through since the recorded failure. The failure time always changes along with its message, `last_error`. The Anthropic Terraform provider returns these fields through its `anthropic_telemetry_destinations` data source.